Diego leads a small team whose service needs three local files to run: two environment files and a JSON file of secrets in `config/`. All three are gitignored. A teammate wrote a shell alias that copies them into every new Claude Code checkout, and people keep forgetting to run it.

Claude Code can do the copying itself. A worktree is the separate working directory it creates for an isolated session, and a `.worktreeinclude` file in the project root names the gitignored files to bring along, one pattern per line:

```text
.env
.env.local
config/secrets.json
```

These three lines copy the two env files and the secrets config into each new worktree that Claude Code creates with git. Patterns follow `.gitignore` syntax, and a matching file is copied only if it is also gitignored. If Diego later adds a `WorktreeCreate` hook, the copying moves into the hook script.